**OpenTelemetry trace deliveries on Claude Platform on AWS**

OpenTelemetry trace deliveries on Claude Platform on AWS don't originate from Anthropic's fixed outbound ranges, `160.79.104.0/21` and `153.61.208.0/20`. They come from other addresses, and those addresses can change. A broader exception exists as well: on Claude Platform on AWS, and on some other clouds and regions, a portion of Anthropic's calls is sent from addresses that Anthropic doesn't list, which are likewise subject to change.